Workload Identity Federation is the recommended replacement for a legacy workspace API key on Claude Platform when the code is a workload that has an identity provider. It needs no long-lived key, so the migration does not swap one stored API key for another. A workspace key is the legacy type of Developer API key that acts as no one and works only in the workspace where it was created. The right replacement depends on where the code runs, and Workload Identity Federation covers the case where an identity provider is available.